# When beta SDKs for a new MCP specification appear

Beta versions of Tier 1 SDKs that support an upcoming Model Context Protocol (MCP) specification are due a month and a half before that specification is released. By then the scope has already been frozen for a month, and the frozen specification is what the betas target. The commitment is stated for Tier 1 SDKs specifically. On the MCP release schedule this step is listed as the SDK beta milestone, at 1.5 months before release.